An Owner on a Claude Team or Enterprise plan controls two things about plugins for the organization's members. One is which plugin sources they see, including which of Anthropic's sources the organization includes. The other is whether members can add plugins of their own. A member who opens the Add menu on the plugins page (claude.ai/customize/plugins) and finds no Upload plugin option should ask an Owner whether members may add their own.